**How to mine close-out notes with the breakdown-diagnosis skill**

Close-out notes are the free text that technicians write when they close a maintenance work order. The breakdown-diagnosis skill in Anthropic's Claude for Manufacturing plugin gives Claude these instructions for using them.

1. **Search the failed asset, then its siblings.** Siblings are machines of the same model. A new machine, or one with thin history, is not a dead end.
2. **Rank by symptom similarity first and recency second.** A note from two years ago describing this exact symptom beats a generic note from last month.
3. **Read the throwaway words.** The skill's reference names "again" as the single highest-signal word in a close-out note. "Still," "same as last time," "temporary fix," and "needs proper repair when we have time" also count, because each is a technician saying the problem is unresolved.
4. **Check for templates before citing anything.** A CMMS (computerised maintenance management system) lets technicians pick stock phrases. Group the notes by exact text and count the makes and models each group spans. Where the record has no model column, take the model from the asset name and say so. Do the grouping in code and print it, so the cited set is the same on every run over the same data.
5. **Sort the groups.** Text shared across makes is shown with the label "same text on N assets — not specific to this machine" and is never cited as this asset's evidence. The same failure on same-model siblings is cited, as a fleet pattern.
6. **Report coverage.** Notes such as "Fixed." "Repaired." and "OK now." say little. State what fraction of the relevant history carried usable notes, and do not over-read a terse note into a pattern. Under the plugin's shared file `absent-is-not-zero.md`, an empty note is not evidence of a simple repair.